A newly hired head of engineering is drafting a plan to bring AI into every department and wants an example of what company-wide adoption consists of.

Randall Hunt, Chief Technology Officer at the cloud consultancy Caylent, gave one in Anthropic's case study of the company. "Caylent runs on Claude," he said, and listed what that meant. Caylent deployed Claude Enterprise company-wide and made Claude Code its engineers' primary development tooling. It instrumented Claude Tag in several workstreams across departments. It built its global context management and autonomous backlog development systems entirely on Claude models.

Hunt said this daily operating experience, combined with Anthropic's pace of innovation, convinced Caylent that it was "building on a compounding technology stack." He added that Caylent puts the same patterns to work for customers through Caylent Accelerate, its agentic delivery system, and ACE, its Anthropic consulting division.